**Online tips or a lesson: the position taken by the PGA – Play Golf listing**

The listing for PGA – Play Golf, an app for Claude, sets two ways of getting better at golf side by side and states a preference between them. Both judgments below belong to the listing.

| Approach | What the listing says |
|---|---|
| Online tips and videos | They "can help." |
| A lesson with the right coach | It is "the most effective way to make lasting improvements and play better golf with confidence." |

Online material is not dismissed in this comparison. It is granted some value and ranked below a lesson. The stronger claim also carries a condition, since it applies to a lesson with the *right* coach and not to any lesson at all.

The coaches in question are PGA of America Golf Professionals. According to the listing, such a professional has expertise and on-course insight that give golfers a clearer understanding of their own game and help them improve in the areas that matter most.

What the app does follows from the preference for lessons. A golfer uses PGA – Play Golf to compare the offerings of different coaches, to see their availability, and to book a lesson that suits the golfer's schedule. Each of those uses leads toward time with a coach.